`InputRequests` and `InputResponses` are two structures introduced by SEP-2322, a Model Context Protocol (MCP) proposal created 2026-02-03. `InputRequests` represents a set of one or more server-initiated requests, such as elicitation or sampling requests, to be sent to the client. `InputResponses` represents the client's responses to those requests. Each is a map with string keys: the values are requests in the first and responses in the second. The proposal is a Final historical record, and the current specification is authoritative.